**Q: Getting a fact right is easy. How do I test whether Claude can reason about something, beyond reciting the correct answer?**

Use a misconception. Choose a domain you know well, such as your profit margin calculations, and write down one common mistaken belief people hold about it. Then ask Claude or another AI assistant to work through that misconception.

When you read the reply, look for one thing: did it address the actual confusion, or did it just restate the correct fact? A response that engages with the confusion deals with where the mistaken thinking goes wrong. A response that only repeats the right answer leaves that confusion untouched. Because you know the topic and the misconception firsthand, you are in a good position to tell the two apart.